**I'm new to MCP servers. When the API behind my tool returns a 404 or 429, what should the error say, and who reads it?**

The model reads it, because an error thrown in a Model Context Protocol (MCP) tool handler becomes the text of the tool result. The TypeScript SDK v2 example in Anthropic's mcp-builder skill therefore maps HTTP statuses to messages that say how to recover:

- 401: "The Example API rejected the API key. Check that EXAMPLE_API_KEY is valid."
- 403: "Permission denied: this API key cannot access that resource."
- 404: "Not found. Check the ID; example_search_users returns valid user IDs."
- 429: "Rate limit exceeded. Wait a minute before making more requests."

Any other status produces a message that reports the HTTP code. The 404 text names the server's search tool as the place to get valid IDs.